**Q: How do I shut off Cowork for my whole org?**

Log in to your Team or Enterprise organization as an Owner or Primary Owner, then:

1. Open **Organization settings > Cowork** (claude.ai/admin-settings/cowork).
2. Find the **Enable for your organization** toggle under **Cowork**.
3. Switch it off.

That disables Claude Cowork for all users in the organization. The toggle decides whether Cowork is available at all. It isn't the control for cloud sessions: whether Cowork sessions can run in the cloud, on Anthropic's infrastructure, is set separately. If cloud sessions are the only thing you want to stop, use that separate control instead.